**`match` on `anthropic_federation_rule`**

`match` is a required argument of `anthropic_federation_rule` in the public beta Anthropic Terraform provider. It holds the conditions that the verified JWT (JSON Web Token) must satisfy for the rule to apply. At least one of `subject_prefix`, `claims` or `condition` is required, and a wildcard-only `subject_prefix` such as `*` does not count. Setting `audience` alone is not sufficient. An `iss` entry in `claims` that equals the issuer's own `issuer_url` is not sufficient either.

```terraform
match = {
  claims = {
    event_name          = "push"
    ref                 = "refs/heads/main"
    repository_id       = "123456789"
    repository_owner_id = "987654321"
  }
}
```